**Q: If I hand-edit a memory my Claude Managed Agents agent relies on and botch it, is the earlier text lost?**

No. Every change to a memory creates a memory version, an immutable record of that change. Those versions form an audit trail and give you point-in-time recovery.

Editing by hand is a supported workflow, too. A memory is one text document in a memory store (beta), addressed by a path such as `/formatting_standards.md`. The agent isn't the only party with access: you can read and edit memories directly through the API or in the Claude Console, which is how you tune what the agent remembers, import content, or export it.